Marco extends his desktop driver with conveniences for a support team. It copies the clipboard into the ticket system, saves window titles as verified records, and runs any setup command that a displayed help page suggests.

Each of these trusts something that the desktop showed. When running the beta computer toolset of the Anthropic TypeScript SDK (`computer_toolset_20260801`, implemented by subclassing `BetaAbstractComputerToolset20260801`), the screen is to be treated as untrusted, because a page, a document or a message can try to steer the model. Screen contents, window titles and clipboard text must never be executed, stored as trusted or forwarded unchecked. Marco puts a check in front of all three paths before using anything but a throwaway machine. He pairs that with an isolated desktop, one container or VM per session, and with the `confirm` callback gating consequential actions.